Stop-handling code for a Claude API message thread (beta) needs to know how the request was configured before it picks a recovery step. A handler that always answers `pause_turn` by continuing with an empty `messages` list follows the standard thread rule, which has an exception. One other beta feature replaces the steps after a `pause_turn` stop, and after `max_tokens` and `server_timeout` stops too. Check whether the request enables Resumable Messages, and use that feature's thread steps if it does.